**Letting Edge open Claude Desktop during plugin sign-in**

To have Microsoft Edge open the `claude://` link with no prompt when a user signs in to a plugin's remote MCP server in Claude Desktop on 3P (third-party), pair the protocol `claude` with the authorization server's origin in an `AutoLaunchProtocolsFromOrigins` entry. If Edge stops the link instead and the sign-in times out after five minutes, look for a pattern like `claude://*` in `URLBlocklist`.